**Q: We upgraded from Claude Opus 4.6 to Claude Opus 5.6. Both advertise 1M tokens of context, so the same amount of text fits, right?**

Less text fits. Claude Opus 4.7 introduced a new tokenizer, the component that splits text into tokens, and it is the current one. With it, 1M tokens comes to roughly 555k words, or about 2.5M Unicode characters. Models from before that change, Claude Opus 4.6 among them, fit about 750k words into 1M tokens. The token limit is equal on your two models, but Claude Opus 5.6 holds fewer words within it. For smaller windows, 200k tokens is roughly 150k words. All of these figures are approximations.